In a comparison table for a screenplay-feedback tool, a developer has merged two Claude Platform options into one row because both mean zero retention. The "works with our own encryption key" column now has no single answer.

The row should be split. Legacy zero data retention (Legacy ZDR) and Enterprise Frontier Safeguards (EFS) are both forms of zero data retention (ZDR), but they differ on customer-managed encryption keys (CMEK). A Legacy ZDR workspace can't have a key attached. An EFS workspace can, and its Sealed Safety Data is written to storage that the customer owns, encrypted under the attached key. If the screenplay tool is to have ZDR and a key in the same Claude Platform workspace, EFS is the row to pick. The table should mark EFS as beta, and the steps are under "Attach a customer-managed key" in the EFS guide.